**How do zero data retention and HIPAA readiness interact on the Anthropic managed Google Cloud offering?**

Claude Models on Google Cloud (Anthropic managed) offers both, but enabling HIPAA readiness in the Claude Console requires an organization without zero data retention (ZDR). ZDR itself is available on request.

A customer whose organization already has a ZDR arrangement sets up a separate organization in another Google Cloud project and enables HIPAA readiness there. Active negotiated pricing with Anthropic is a requirement for HIPAA readiness, and the separate organization must have it too. Enabling HIPAA readiness is permanent for the organization where it's turned on: an administrator can't disable it.